Whether sessions still point to an environment decides how a Go developer can take it out of service in Claude Managed Agents (beta). A session names its environment through `EnvironmentID` when it is created. If such sessions exist and have to keep going, freeze the environment as read-only with `client.Beta.Environments.Archive`. Once zero sessions reference it, removal becomes possible through `client.Beta.Environments.Delete`. The Anthropic Go SDK call for the first case, with sessions still in place, looks like this:

```go
if _, err := client.Beta.Environments.Archive(ctx, environment.ID, anthropic.BetaEnvironmentArchiveParams{}); err != nil {
    panic(err)
}
```